**Optional headers on a workspace membership removal**

A DELETE request to `/v1/organizations/service_accounts/{service_account_id}/workspaces/{workspace_id}` in the Claude API can carry a version string, such as `2026-10-21`, and an array of AnthropicBeta values. The string goes in the `anthropic-version` header and the array goes in the `anthropic-beta` header. Neither one is required by this endpoint, which the beta organization API names Remove Workspace From Service Account.